The jurisdiction questions in the ip-legal plugin's cold-start interview (anthropics/claude-for-legal) come with suggested answers for each of three topics. For marks, they name the US (USPTO), the EU (EUIPO), the UK (UKIPO), Madrid member states, national filings elsewhere, and common-law only. For patents, they name the US, the EPO, PCT national phase countries, and specific jurisdictions that matter, such as Germany, Japan and China. For enforcement, they ask about US federal or state level, outside the US, and whether it happens through watch services or only reactively.